**One choice from plain values in MCP elicitation**

When a user should pick exactly one value and the values read well on their own, a Model Context Protocol (MCP) enum schema can be this small:

```json
{ "type": "string", "enum": ["Red", "Green", "Blue"] }
```

Both properties shown are mandatory: `type` must equal `"string"`, and `enum` needs one or more strings. A string `title` or `description` may be added, while anything else is blocked by `additionalProperties: false`. These rules form `UntitledSingleSelectEnumSchema` in the meta-schema that SEP-1330 (created 2025-08-11) proposed. For binding requirements, consult the current specification rather than the SEP.